**`docker compose up -d` after an allowlist edit**

In a Docker Compose deployment of self-hosted Claude Managed Agents, this command applies a newly added host on the server's allowed hostnames list:

```bash
docker compose up -d
```

That list, `egress.allowed_hostnames`, names the only hosts that the egress gateway connects to. The Compose stack sets it through `CMA_EGRESS__ALLOWED_HOSTNAMES` in `.env`, with commas between hosts. Kubernetes deployments use a different route: the procedure for applying a change to the settings file.